Auctioneer Fiona wants clickable bidding controls across the bottom of her charity auction's video, and a second clickable panel near the top. Her developer says the first is straightforward and the second runs into a limit.

The Zoom Apps SDK method `drawWebView` embeds the app's webview as an interactive overlay in immersive mode, the Layers API layout that takes over the meeting video area. It is placed with `x`, `y`, `width`, `height` and `zIndex`:

```javascript
await zoomSdk.drawWebView({
  x: 400, y: 600,
  width: 480, height: 100,
  zIndex: 2
});
```

The limit, stated in the Zoom plugin's guide in Anthropic's `knowledge-work-plugins` repository, is that only one webview is allowed per rendering context, which is what `runRenderingContext` starts. Fiona therefore gets a single interactive overlay rather than two separate ones. The `zIndex: 2` in the guide's example puts it on top of everything.